**Totals assigned to the wrong people**

Omar's budget checker prepares expense results sorted by employee number and pairs them by position with the tool requests in Claude's response. A colleague notices one engineer's spending listed under another's name.

The checker uses programmatic tool calling (PTC), where Claude's code calls tools from the code execution environment, and parallel calls can arrive unsorted. In the Claude Cookbook PTC tutorial's example run (November 24, 2025, `claude-sonnet-4-6`), eight parallel `get_expenses` calls came in the order ENG007, ENG005, ENG008, ENG006, ENG003, ENG004, ENG002, ENG001.

The tutorial's Python agent loop links each `tool_result` to its call through `tool_use_id` and returns all results in one user message. A condensed version fixes Omar's pairing, with `tool_functions` mapping tool names to functions:

```python
tool_results = []
for block in response.content:
    if isinstance(block, BetaToolUseBlock):
        result = tool_functions[block.name](**block.input)
        tool_results.append({
            "type": "tool_result",
            "tool_use_id": block.id,
            "content": str(result),
        })
messages.append({"role": "user", "content": tool_results})
```

The full loop uses `json.dumps` for dictionary results.